**Is there a worked example of hosting an agent built with the Claude Agent SDK?**

*I learn best by running things step by step. Does Anthropic have a hands-on tutorial for taking an Agent SDK app off my laptop and hosting it?*

Yes. Anthropic publishes a Hosting cookbook for the Claude Agent SDK, written as a notebook that walks through hosting an agent. It lives in the `anthropics/claude-cookbooks` repository on GitHub, at the path `claude_agent_sdk/07_Hosting_the_agent.ipynb`. The direct link is https://github.com/anthropics/claude-cookbooks/blob/main/claude_agent_sdk/07_Hosting_the_agent.ipynb.

Deployable code accompanies the notebook in the same repository, covering Docker, Modal, and Kubernetes. One piece of background helps when reading it: calling `query()` makes the Agent SDK spawn a separate `claude` CLI subprocess, so each running agent is a long-lived process tied to local state.